**Why one Claude Code install stays fresh and another falls behind**

Whether updates arrive by themselves depends on how Claude Code was installed. A copy that came from Homebrew or WinGet gets no automatic updates, and its owner has to run `brew upgrade claude-code` or `winget upgrade Anthropic.ClaudeCode` from time to time. A copy placed by the native installer updates itself in the background. For a native install where waiting is not wanted, one command triggers the update on the spot:

```
claude update
```